**Is one toolset-level edit enough to make every call wait?**

It isn't when some tools have their own policy. With Claude Managed Agents on Amazon Bedrock, available in beta, a policy on an individual tool's entry beats the one on its toolset, and resending an entry as you read it preserves the old value. A person reviews all of the toolset's calls only after this value appears at both levels:

```json
{"type": "always_ask"}
```

The per-tool level is every `configs` entry (`Configs` in C# and Go) that names a different policy. The toolset level is `default_config.permission_policy`, spelled `defaultConfig.permissionPolicy` in Java and PHP and `DefaultConfig.PermissionPolicy` in C# and Go.